**High marks for an output nobody wanted**

An eval of a Claude-powered email drafter hands a top score to a draft that the app's owner would reject. The criteria seemed reasonable when they were proposed. The problem became visible only because real outputs were placed beside their grades. No other method reveals that grading rules favor the wrong thing, which is why the build-eval workflow runs the rubric, the list of criteria a judge scores against, on a few actual cases before approval.